Scanning a whole repository suits a background run of many agents, while one or two files do not. A Claude Managed Agents (beta) agent on `claude-opus-5-6` gets that rule through its system prompt and the ability through dynamic workflows. This Python example (SDK 1.13.0 or later; not for Amazon Bedrock) also disables both web tools, all in one `client.beta.agents.create` call:

```python
agent = client.beta.agents.create(
    name="Repository Scanner",
    model="claude-opus-5-6",
    system="You review code. When you're asked to scan a whole repository, start a workflow run that reads it in parallel and combines the findings. Review one or two files yourself, without a run.",
    tools=[{"type": "agent_toolset_20260401",
            "default_config": {"permission_policy": {"type": "auto"}},
            "configs": [{"name": n, "enabled": False} for n in ("web_fetch", "web_search")]}],
    multiagent={"type": "multiagent_20261001", "workflows": {"type": "enabled"}},
)
```